**Q: I assumed a chat could only describe a 3D model or a PDF in words. Is that still the limit for MCP servers?**

No. With MCP Apps, the extension that lets Model Context Protocol servers return interactive HTML interfaces, the real viewer is embedded in the conversation. When a user asks to review a PDF, look at a 3D model or preview generated images, a written description falls short, so the app shows the content itself with controls to pan, zoom and rotate. The ext-apps repository has related examples, including `pdf-server` and `threejs-server` for Three.js scenes. Whether the viewer renders depends on the client, because host support for MCP Apps varies.